**Naming patterns in the Claude Managed Agents SDKs, and where they break**

Claude Managed Agents is a beta feature, so its SDK methods sit under `client.beta` in Python and TypeScript, which share the method names below, and under `client.Beta` in Go. Learning one resource family predicts most of the others, with a few exceptions.

*The full pattern: environments.* Python and TypeScript offer `client.beta.environments.create`, `retrieve`, `update`, `list`, `delete` and `archive`. Go renames the first two and capitalizes the rest: `client.Beta.Environments.New`, `Get`, `Update`, `List`, `Delete` and `Archive`. Treat `archive` with care, since an archived environment is in its terminal state and no unarchive exists.

*Exception one: session resources.* The verb for attaching a resource to a session is `add`, not `create`. The whole family is `client.beta.sessions.resources.add`, `retrieve`, `update`, `list` and `delete`.

*Exception two: session threads.* Threads are the per-subagent event streams of a multiagent session, and they have a shorter set of methods: `client.beta.sessions.threads.list`, `retrieve` and `archive`, or `client.Beta.Sessions.Threads.List`, `Get` and `Archive` in Go. The archive method sends ArchiveThread, `POST /v1/sessions/{session_id}/threads/{thread_id}/archive`.

*Exception three: self-hosted work.* Calls for the work queue of a self-hosted environment are nested under `environments.work` and have their own verbs. Halting a work item that has been claimed is `client.beta.environments.work.stop` in Python and TypeScript. It maps to StopWork, `POST /v1/environments/{environment_id}/work/{work_id}/stop`, which authenticates with `x-api-key`.

| Goal | Python / TypeScript method |
| --- | --- |
| New environment | `client.beta.environments.create` |
| Attach a session resource | `client.beta.sessions.resources.add` |
| Fetch one thread | `client.beta.sessions.threads.retrieve` |
| Stop claimed work | `client.beta.environments.work.stop` |